**MYOB period references**

For MYOB reports, the report-builder skill in Anthropic's Small Business plugin reads any period reference against the business financial year. Phrases such as "last quarter" or "FYTD" (financial year to date) therefore follow the business's own year, and calendar periods apply only when the owner says calendar. The skill also tells Claude to resolve the financial-year dates once and then reuse them across the whole run.